A smart-home controller unpacks Claude's tool input in sequence, assuming the room comes first and the brightness second. One evening the brightness value lands in the room variable.

Position isn't a safe way to read structured outputs, the Claude API features that hold Claude's output to a JSON Schema. The ordering rules depend on the kind of output:

* In strict tool use (tools with `strict: true`), the properties of a tool input can come in any order. This is the controller's case.
* In JSON outputs, required properties follow the order of the schema's `properties`.
* Optional properties can, with most schemas, turn up in any position.

The controller should parse the JSON and look up each value by its key. These two inputs then give the same result:

```json
{ "room": "kitchen", "brightness": 40 }
```

```json
{ "brightness": 40, "room": "kitchen" }
```